Must your Claude API requests say which workspace they are for? They must when a personal or service account key is valid in several workspaces, which is the case for a key scoped to the organization. The alternative is a key valid in just one workspace. That key has two extra ways to stop: the workspace gets archived, or the key's owner no longer has access to it. The property that separates these two behaviors is the Developer API key's scope.